The content capture check for Claude Desktop on third-party (3P), which looks in stored logs for the test prompt `Run this command: echo laptop1-capture-check`, also works when the OpenTelemetry Collector writes to an S3 bucket. Create an empty folder and download into it the files written since the prompt was sent. Then run the search below with that folder's path in place of `/var/log/claude-otlp`, and delete the folder afterward.

```bash
grep -rohE '(prompt|tool_input)"[^}]*laptop1-capture-check' \
  /var/log/claude-otlp | sort -u
```